A tile supplier's homemade pricing helper tests each suggestion against store limits at the moment it is drafted. After that, the suggestion waits in a queue and goes through unchecked whenever a manager clicks.

Claude for commerce, an open-source blueprint for commerce agents on Claude, runs the check twice in its merchant agent. Each proposed write is a staged change, meaning a pending write that the operator previews before approving. Guardrails are evaluated when the change is staged and once more when it is applied. They include the maximum price move, promotion depth, restock size, campaign budget, and protected fields.

Clearing the first check therefore guarantees nothing about the second. A developer adapting this design keeps the guardrail test in both steps. The change also still needs a person's approval outside the conversation before it applies.